Version 1.66.0 of the Anthropic Ruby SDK, released on 2026-08-26, added the `updates` thinking display mode as a beta feature and brought support for Organization API endpoints. The same release added discriminator enums to the SDK's discriminated union modules and filled in missing `anthropic-beta` values. The Organization API endpoints became generally available later, in version 1.75.0 on 2026-09-30.